A logistics company runs dispatch agents on its own servers, and those agents reach a route-planning tool through an authorization server that another team manages. The operations engineer wants to install a newer release without surprising that team.

The setup is self-hosted Claude Managed Agents with workload authorization grants (WAG), a beta feature. The server signs a short-lived JWT that identifies an agent and trades it at the authorization server for an OAuth access token, which lets the agent call a protected MCP server. Two parties take part in that exchange, so both need to know when it changes.

Before upgrading, the engineer opens the new release's `CHANGELOG.md` and looks for changes to grants. Any that turn up get reported to the administrator of every authorization server that the deployment uses.